A data analyst's connector dashboard shows a few rows labeled with unreadable strings, and he keeps a hand-made lookup table to translate them. The dashboard is fed by Get Connector Usage (`GET /v1/organizations/analytics/connectors`), the Claude API endpoint for Claude Enterprise organizations that requires a `read:analytics` key.

The odd labels appear because some rows hold an opaque connector id in `connector_name` instead of a readable name. For those rows, `connector_display_name` supplies a human-readable name, resolved at request time from the organization's connectors, including ones that have since been removed. He can show that field as the label while still treating `connector_name` as the key, since it is the row's stable key for sorting and pagination. The filter `filter[]=connector_name:{value}` also matches these rows by display name. Display names are not unique and the field can be null, so the label needs a fallback to `connector_name`.